To collect the results of an earnings review for a given ticker, look in `./out/`. The note is at `./out/note-<ticker>.docx`, and the updated financial model is at `./out/model-<ticker>.xlsx`. Both are produced by `note-writer`, the worker that holds the `Write` tool in the Earnings Reviewer managed-agent template of Anthropic's `anthropics/financial-services` repository on GitHub.